**The `upstreams` list of `gateway.yaml`**

`upstreams` tells the Claude apps gateway where inference goes. Each entry names a `provider` and sets the keys for it. In the example configuration, `anthropic` and `anthropicAws` authenticate with `auth.api_key`; `bedrock`, `mantle` and `vertex` use `auth: {}`; and `foundry` uses `auth: { use_azure_ad: true }`.

```yaml
upstreams:
  - provider: anthropic
    auth:
      api_key: ${ANTHROPIC_API_KEY}
  - provider: bedrock
    region: us-east-1
    auth: {}
  - provider: mantle
    region: us-east-1
    models: [claude-opus-4-8, claude-opus-4-7, claude-haiku-4-5]
    auth: {}
  - provider: anthropicAws
    region: us-east-1
    workspace_id: wrkspc_...
    auth:
      api_key: ${ANTHROPIC_AWS_API_KEY}
  - provider: vertex
    region: us-east5
    project_id: example-prod
    auth: {}
  - provider: foundry
    resource: example-foundry
    auth: { use_azure_ad: true }
```